Tomás works in procurement. He is not a lawyer, but he can call his company's outside attorney when a supplier dispute heats up. Setting up a litigation tool, he wonders how to describe himself.

Part 0, the opening stage of the `cold-start-interview` skill in the litigation-legal plugin (GitHub repository anthropics/claude-for-legal), asks: "Who'll be using this plugin day to day?" It offers three options:

1. Lawyer or legal professional: an attorney, paralegal, or legal ops person working under attorney oversight.
2. Non-lawyer with attorney access: a founder, business lead, contracts manager, HR or procurement person who has an in-house or outside attorney to consult.
3. Non-lawyer without regular attorney access: someone handling the matter alone.

Tomás fits option 2. The answer matters because it feeds the work-product header on briefings, chronologies, privilege logs and demand drafts.